**Lookup table: matching an advisor's question to a connector**

In Anthropic's Claude for Financial Advisors plugin for Claude Cowork, a connector gives Claude access to a third-party system the firm uses. The table pairs typical questions with listed connectors.

| Question | Connector | What it brings |
| :-- | :-- | :-- |
| What does the custodian show? | Schwab | Accounts, balances, positions and lots, transactions, alerts |
| What is the reconciliation status? | Envestnet Tamarac | Portfolio and performance reporting, with reconciliation status |
| Who is out of tolerance? | Black Diamond | Rebalancing data and tax loss harvesting opportunities |
| How do public and private markets look together? | Addepar | Governed access to portfolio data and analytics |
| Can reporting and client records come from one connector? | Orion Advisor Solutions | Orion Connect reporting and Redtail CRM records |
| What is the tax impact of a new portfolio? | 55ip (J.P. Morgan Asset Management) | Tax transition technology |
| Is the plan on track? | MoneyGuide | Net worth, probability of success, goals |
| Can a plan be created or updated? | Conquest Planning | Strategic Advice Manager planning engine |
| What does the estate plan say? | Wealth.com | Trust and will summaries, full balance sheet |
| What alternatives does the client hold? | iCapital, CAIS | Alternative-investment holdings and fund data |

Some connectors do more than retrieve. Black Diamond lets advisors generate client reports, tasks and rebalance sessions, with their approval. The plugin sets the same condition everywhere: each write to a client system pauses, and anything written back to an external system requires the advisor's explicit approval.